# Two thread lifecycles in Claude Managed Agents

When an agent in Claude Managed Agents (beta, header `managed-agents-2026-04-01`) hands work to other agents, that work happens in separate session threads. How long a thread lasts, and whether the agent can write to it again, depends on how the work was handed off.

**Subagent threads.** A subagent is an agent that receives a task directly from the agent the session runs. Every subagent gets a session thread of its own, and you can list and stream these threads. The delegating agent reads the report and chooses the next step. Because the thread remains available until you archive it, that step can be another message to the same subagent.

Two limits shape this pattern. Delegation stops at one level. A session also holds no more than 25 child threads at once, and idle threads count toward the 25. Advisor threads and the threads of a workflow run are outside the count.

**Workflow run threads.** A dynamic workflow is a program, written by the agent, that orchestrates many agents in the background. Context and results move between those agents programmatically, with no direct involvement from Claude. The main session thread is left free to talk with the user and to check on one or several runs and report their progress. The agent cannot send follow-up messages to a run's threads, and the server has archived each of them by the time the run ends.

Subagents therefore suit work where the agent needs to come back to a helper after its report, or where it needs specialists that you list, each with its own system prompt and tools.

On Amazon Bedrock, the agent's `multiagent` block takes only the `coordinator` type, and neither the `multiagent_20261001` type nor advisor models are available.